A wedding caterer has three inquiries waiting in HubSpot: one arrived yesterday, one two weeks ago, and one three months ago. She assumes the freshest inquiry earns the most for timing.

The lead-triage skill in Anthropic's Small Business plugin weighs it differently. Its urgency dimension, scored 0–25, includes lead age, taken from the `createdate` field. A lead that is 7–21 days old gets +10, because the skill treats that span as the prime follow-up window. Leads under 7 days old get +5, and leads over 60 days old get −5. On age alone, the caterer's two-week-old inquiry earns +10, yesterday's earns +5, and the three-month-old one loses 5 points.